`capabilities.compaction` is a Models API field that, when read with the `compact-2026-09-04` beta header, reports support for on-demand compaction itself. Its scope stops there. The field does not say whether the append-only form, in which thinking in the kept turns stays valid under preserved thinking, is available. That form's models and platforms appear in the Availability section of `https://platform.claude.com/docs/en/build-with-claude/compaction-thinking-blocks`.